**Projects in Claude**

A project in the Claude app is a self-contained workspace. Each one has its own memory, its own chat histories, its own knowledge base of uploaded documents and its own customized instructions, so it acts as a dedicated environment for one stream of work. Projects suit three jobs well: storing knowledge that Claude should reference, keeping related chats together around a topic or work area, and collaborating with team members who need the same shared context. Sharing with teammates is available on Claude for Work plans, meaning Team and Enterprise.